Before letting generated code invoke a tool many times, a developer should ask whether that tool is safe to run programmatically and repeatedly with no person overseeing the calls. The question matters because Claude's code can orchestrate a whole workflow in the code execution environment instead of returning to the model for each invocation. A yes answer satisfies one of the conditions for choosing Programmatic Tool Calling (PTC) on the Claude API.